**Do I have to build a second SDK client for organization and user profile calls on Claude Models on Google Cloud (Anthropic managed)? They seem to use a different address than Messages.**

One client is enough if you leave the base URL unset. The address does differ: organization-level routes under `/v1/organizations/`, user profile routes under `/v1/user_profiles`, and routes under `/v1/compliance/` use a base URL with no workspace in it:

```text
https://claude.googleapis.com/v1/projects/{project}/locations/global/claudeOrganization/invoke
```

Other endpoints use the workspace form, `.../locations/global/workspaces/{workspace}/invoke`. The latest version of the SDK client (`AnthropicGoogleCloud` in Python, currently in beta) picks between the two for each request, provided you haven't set the base URL yourself. Over raw HTTP, you choose the matching URL and append the Claude API path.